Half of the standard API price is what a developer pays for Claude requests that are submitted together for asynchronous processing. The saving is not restricted to one token type: it extends to output tokens, input tokens, and special tokens alike. This 50 percent discount on all usage comes from sending the work through the Message Batches API.